A pharmacy chain's onboarding bot posts "Ask Claude here" tips only in Slack channels where Claude is on. It skips dozens of store channels because its Python check finds no value:

```python
client = anthropic.Anthropic()

channel = client.beta.organization.claude_tag.slack_channels.retrieve(
    "slch_011CZkZmRt4vNq8sHbYw2KdX"
)

print(channel.settings.enabled)
```

This call is Get Slack Channel in the Claude Tag API (beta, Claude Enterprise organizations only), run with the Enterprise Admin API key in `ANTHROPIC_API_KEY`. It doesn't send the `include_inherited` parameter, so the response holds only the values stored on the channel. A setting that the channel inherits is `null` in the JSON.

A `null` for `enabled` therefore doesn't mean that Claude is off. To learn whether Claude is on, the bot needs to read what applies in the channel, inherited settings included, instead of deciding from the stored value.